Three conditions can rule out storing an API key on a Claude Code cloud environment for Anthropic's agent proxy to attach. The environment may be self-hosted rather than Anthropic-hosted. The organization may use customer-managed encryption keys, which blocks saving. Or the API may not accept connections from the internet, a requirement because the requests depart from Anthropic's network. The plans that offer this capability are Pro, Max, Ultra, Team, and Enterprise, and the feature is named network secrets.